A millwright replaced a coupling on a pump this morning, and by afternoon the pump is down again. The plant's maintenance history reaches Claude only through last night's export, so the morning's job is not in it. The `breakdown-to-next-report` skill in the Claude for Manufacturing plugin offers three cheap mitigations for when no CMMS connector, a live link to the maintenance system, is available. The technician can trigger an on-demand export. He can paste or upload the work orders for that asset. Or he can simply describe recent work in conversation. Any one of the three satisfies step 2 of the chain, the step that reads sensor window, history, photos and manual together, and the skill says to build the chain so that any one is enough. Telling Claude about the coupling in the chat would do.